**Sora 2 Image-to-Video in the QuickDesign skill**

QuickDesign is a service for generating AI images and videos, and its command-line tool lets a person or a Claude Code agent drive it from a terminal. The QuickDesign skill in the anthropics/claude-plugins-community repository includes a model page for Sora 2 Image-to-Video, registered under the slug `sora2-i2v` with category `video_generate`, provider `kie` and status opt-in. The skill characterizes Sora 2 as a cinematic single-shot model. Its native audio mix is cleaner than Seedance's, but it has no reference grammar (labels such as `@Image1` that point at a reference image from inside the prompt) and no audio-continuity primitive.

The opt-in status shapes how Claude treats the model. Claude is told to pick it only in two situations: when the user explicitly opts in for audio quality, with phrases like "Sora 2", "use Sora" or "Sora kalitesi", or when the brief calls for a cinematic single shot rather than a multi-segment UGC (user-generated-content style) video.

A suitable job, in the skill's terms, is one shot lasting 4, 8 or 12 seconds that needs no cuts between segments. The voice must not have to match across segments either, since Sora 2 does not accept `audio_urls`.

The cleaner audio still needs guarding. Sora 2 produces native audio whose music bed is less aggressive than Seedance's, yet it can still layer music in, so the skill keeps the line `No music score.` in the prompt. Like Seedance, Sora 2 also hallucinates subtitles, and the remedy is to add `No subtitles or on-screen text.`